Kofi is a freelance developer who sets up monitoring for each new client and tears it down when a contract ends. He wants to know whether an AI assistant could handle both halves of that chore in Honeybadger, or only the setup.

The Honeybadger plugin in the Claude marketplace, which is Honeybadger's official MCP server, lists eight creation tools, and every one has a delete tool for the same kind of object. The pairs are:

```
create_alarm          delete_alarm
create_check_in       delete_check_in
create_dashboard      delete_dashboard
create_fault_comment  delete_fault_comment
create_ingestion_key  delete_ingestion_key
create_integration    delete_integration
create_project        delete_project
create_site           delete_site
```

For a new client, the tools that fit are ones like `create_project`, `create_site` and `create_alarm`. When the work is over, `delete_project`, `delete_site` and `delete_alarm` are their counterparts. Kofi also chooses the access level, since the server can be granted read-only or read/write access to his account.